**Decision guide: does a request fit CMO Studio?**

CMO Studio is a Claude marketplace plugin for getting apps online. Three questions help match a project against what its listing claims.

**1. Is the request about going online?** The plugin includes a component called cmo-studio, and its description says when it should be used: when the user wants to put an app, website or bot online, or asks where to host it. The examples given include deploying a Flask, Django, FastAPI, Node.js or Python project, keeping a Telegram bot running 24/7, and GDPR-ready hosting. A person who only asks where something could be hosted already falls within that description.

**2. Is the project one of the named hosting types?** According to the listing, the hosting covers Node.js, Python, .NET and static projects. Node.js and Python appear both in that list and among the cmo-studio examples. Flask, Django and FastAPI are Python frameworks, which matches the Python entry.

**3. Does the app need more than a host?** Besides hosting, the listing offers Postgres databases, file storage and transactional email, all in one place. An app that keeps its data in Postgres, stores files and sends transactional messages would find each of those needs among the listed services.

The choice of coding tool is not a deciding factor by the listing's account, which says that apps can be put online from Claude Code, Cursor or any AI agent.